**A year of experiments left in one settings file**

A freelance data journalist has tried many add-ons for her AI application. Her settings file now holds fourteen entries, and she recognizes perhaps six.

Each entry is a local Model Context Protocol (MCP) server: code downloaded from the internet and run as a child process of her user account, able to read anything that account can read. On a personal machine, the cleanup goes like this:

- Open the MCP client's configuration and make sure every server in it is known.
- Remove the servers that are no longer used.
- Check that each remaining server came from an identifiable publisher and that its version is pinned.
- Run servers that need nothing from the machine remotely, not as a local process.

Her weather lookup server, which only calls a web API, falls under the last point. She can also rotate any credential a removed server held.